**What's the install command for the offline Claude Desktop package on Ubuntu, and what if the device can't reach a mirror?**

From the folder that holds the `.deb` of Claude Desktop on third-party (3P), run:

```bash
sudo apt install ./claude-desktop-offline.deb
```

When `apt` can't reach a mirror, it stops with `Failed to fetch`. Use this instead:

```bash
sudo apt install --no-install-recommends ./claude-desktop-offline.deb
```

The fallback leaves things out. It skips the packages for tasks, the sandbox and SSH remote sessions. It also skips `gnome-keyring`, which the app needs to save sign-ins and encrypt saved keys unless the device has KDE Plasma. Install the skipped packages before people start work on the device.